The Admin API documentation on Claude Platform covers organization management in six pages. A guide explains authentication, SDK/CLI usage and member, invite and key management, and a reference specifies parameters, responses and pagination. The remaining four pages deal with workspaces, the Rate Limits API, WIF administration and the legacy Usage & Cost Reports.